**Roles that passed through `mcp` conversion in Go v1 now fail in v2 (Claude API)**

Any role value could end up in a message under v1 of the Claude API Go SDK, because the conversion function in the `mcp` package copied it as given. After the upgrade to v2, which uses API version `2026-10-21`, a role outside `user` and `assistant` produces an error instead of being copied. Callers of `mcp.ToMessage` should be ready to handle that error, whose type is `*mcp.UnsupportedValueError`.